Platform engineer Jonas maintains a home-made script that wakes every night, calls a model, and tidies a backlog on a company server. He wants to replace it, keep the nightly timing, and have the work still run on his own machines.

Claude Managed Agents, the developer product configured on the Claude Platform through the Managed Agents API with a Claude API key, splits this into three parts. The agent is defined by its model, system prompt, tools, MCP servers, and skills. An environment chooses where the agent's sessions run, either a cloud sandbox or a self-hosted sandbox on your own infrastructure. A scheduled deployment runs the agent on a cron schedule.

Jonas defines the agent, picks an environment with a self-hosted sandbox, and adds a scheduled deployment for the nightly run.